Oluwaseun, a game studio's build engineer, sees that a workflow ran but Claude did nothing. He needs to work out whether something broke or whether that silence was expected.

Claude Code Action, from anthropics/claude-code-action, determines its mode with three rules:

1. If `prompt` is provided, it runs in agent mode, for automation.
2. If there is no `prompt` but @claude is mentioned, it runs in tag mode, for interaction.
3. If neither is present, no action is taken.

Oluwaseun checks his step and finds no `prompt`, then reads the comment that started the run and finds no @claude. The third rule applies, so doing nothing was the documented result. To get a response, he can add a `prompt` or mention @claude. This logic is set out in docs/experimental.md, which cautions that experimental features are unstable, unsupported in production, and may change or be removed.